**Q: While updating our Claude MCP connector code I wrote `"configs": ["search", "fetch"]`, since that's how the old allowlist looked. A reviewer flagged it. What's wrong with it?**

The shape is wrong. In the deprecated `mcp-client-2025-04-04` format, `tool_configuration.allowed_tools` was an array of tool names. Its replacement in the MCP connector (beta, Messages API) is `configs` on the MCPToolset, the `mcp_toolset` object in `tools`, and `configs` is an object keyed by tool name. Each allowed tool gets its own key with the value `{"enabled": true}`. The allowlist pattern also has a second part, `default_config.enabled: false`, which leaves the server's other tools off:

```json
{
  "type": "mcp_toolset",
  "mcp_server_name": "example-mcp",
  "default_config": {"enabled": false},
  "configs": {
    "search": {"enabled": true},
    "fetch": {"enabled": true}
  }
}
```

Send it with the migration's target header, `mcp-client-2025-11-20`.